A request to the beta Claude Tag API may set a Slack channel up and only then run into a `settings.environment_id` that matches no Environment the organization can reach. The result is a 404, yet the channel remains set up and all of its settings are unset. Its identifier, which begins with `slch_`, can be read from `slack_channel_id` in the error's details. The error code is `slack_channel_set_up_environment_not_found`.